`GET /v1/organizations/rbac_groups` determines which groups can be targets of a plugin installation setting in the Claude Enterprise Plugins API. When `POST /v1/organizations/plugins/{plugin_id}/installation_settings/{target}` names a group by its `rbac_group_` ID, that group must be one the organization can see in this list; otherwise the request returns `404`. A successful change leaves the plugin's `updated_at` untouched and is recorded on the Compliance API Activity Feed.